**Q: Claude Code just writes code for you, right? I'd still need something else for planning and debugging?**

Writing code is only one part of it. Claude Code is Anthropic's product for building software with Claude, and it covers four activities: planning, writing, debugging, and shipping. It is meant to be used wherever you code.

Keep it distinct from Claude Platform, which has a different purpose. Claude Code is for a developer who wants to build software with Claude's help. Claude Platform is for building Claude into your own products through the API, Claude Console, and MCP. Claude Academy (academy.claude.com) offers free learning material on both products.